`/deposition-prep`, the skill that builds deposition outlines in the litigation-legal plugin of Anthropic's claude-for-legal repository, states three things it does not do. It does not take the deposition: "The outline is a map; the attorney drives." It does not predict what the witness will say; it prepares for likely answers, but witnesses surprise. It does not decide what to ask on the fly, because follow-ups are the attorney's judgment in the room.